**Approval is given, but the back end has no tokens yet**

The customer's click on approve doesn't finish a Linked billing link, since your back end still lacks the connection ID and the OAuth tokens. The browser arrives from `auth.claude.com` carrying a code. Once your back end has verified `state` and `iss`, it passes that code back to `auth.claude.com` and saves the ID and tokens in the reply. In this Claude Platform OAuth beta flow, that request is called the code exchange.